To understand the full user flow around a piece of text, Claude can be directed to view the screen context in Figma and check the design's character limits and layout constraints; this applies only when a design tool is connected. A connected knowledge base brings different instructions: retrieve the brand voice guidelines and content style guide, and look for existing copy patterns and terminology standards. Both sets of conditional steps are written into the ux-copy skill in Anthropic's Design plugin.